Having to explain the codebase again in each new AI session, while AI-generated changes wander from the original vision, is the "predictable wall" awaiting founders who go without specs, architectural decisions and context files like CLAUDE.md (a markdown file of project instructions for Claude Code). That warning comes from Anthropic's Founder's Playbook, which sets two related goals for an AI-native startup's minimum viable product (MVP) stage: invest in persistent context from the first day, and move quickly without taking on technical debt of the compounding kind.